# Life of a Zoom UI Toolkit component in React, from mount to unmount

The partner-built Zoom plugin for Claude includes a React example for the Zoom Video SDK UI Toolkit, a set of pre-built video conferencing components. The example is a `'use client'` component named `VideoSession`, and its work happens inside one `useEffect`.

**Mount.** The component renders a container `div` held by the ref `containerRef`. The effect sets a flag, `let mounted = true`, and calls an async `init` function.

**Token request.** `init` POSTs `sessionName`, `userName` and `role` to the backend endpoint `/api/zoom-token` and receives the JWT signature, the session token.

**Imports.** It dynamically imports `@zoom/videosdk-zoom-ui-toolkit`, takes the default export, stores it in `uitoolkitRef`, and then imports the toolkit CSS.

**Guard.** Because these steps are asynchronous, the component may have unmounted in the meantime. This check stops it from joining in that case:

```typescript
if (!mounted || !containerRef.current) return;
```

**Configuration.** The config object carries `videoSDKJWT` (the signature), `sessionName`, `userName` and `featuresOptions`, where `video`, `audio`, `share`, `chat`, `users` and `settings` are each set to `{ enable: true }`.

**Join.** `uitoolkit.joinSession(containerRef.current, config)` joins the session and renders into the container. Callbacks registered with `uitoolkit.onSessionJoined()` and `uitoolkit.onSessionClosed()` cover joining and closing.

**Cleanup.** The function returned from the effect clears the flag, closes the session and then destroys the toolkit:

```typescript
return () => {
  mounted = false;
  if (uitoolkitRef.current && containerRef.current) {
    uitoolkitRef.current.closeSession(containerRef.current);
    uitoolkitRef.current.destroy();
  }
};
```